**I'm curious about the people side of this. I'd assumed Amazon just plugged Claude into Alexa+ on its own, with nobody from Anthropic really involved. Is that how it went?**

No, Anthropic describes a joint effort. When it announced that Claude models are helping power Alexa+, the company said that teams from Amazon and Anthropic had worked closely throughout the preceding year. On Anthropic's side, Chief Product Officer Mike Krieger led a team whose work, in Anthropic's words, "helped Alexa+ to get the full benefits of Claude's capabilities." So a senior Anthropic executive headed a group working on Alexa+, and the cooperation between the two companies ran across the year before the announcement.